**400 error mentioning `event_deltas`**

*I figured I could pass any event type to get it streamed incrementally from Claude Managed Agents, so I tried a few. The API answered 400 and named `event_deltas`. What does it want?*

Only two values are accepted: `agent.message` and `agent.thinking`. The `event_deltas[]` query parameter opts a stream connection in to live previews (a beta feature), and any other event type in it produces that 400. Repeat the parameter once per type you want. In the Python SDK you pass a list:

```python
with client.beta.sessions.events.stream(
    session.id, event_deltas=["agent.message", "agent.thinking"]
) as stream:
    for event in stream:
        print(event.type)
        if event.type == "session.status_idle":
            break
```

Sending more than 100 values also returns a 400.